**Q: Is it true that missing a grant report can hurt you even after you've already won the money?**

Yes, according to the gotchas file of the grant-rfp-writer skill in Anthropic's small-business plugin. The file says a missed grant report can cost an organization its next award and sometimes claws back the current one, meaning funding already awarded is taken back. It calls dropping post-award obligations a more common failure than losing the bid. The explanation it offers is that the work feels finished at submission, so the obligations that come with a win get dropped. Its example of the mistake is short: "Award announced, celebrate, close the file."